A flooring retailer's app uses Claude to suggest hardwood, tile, vinyl or carpet for a customer's room. The buying team has just started stocking cork, and the developer, Femi, dreads wedging a fifth set of criteria into an already crowded prompt.

A parallelization workflow handles that kind of growth well. The pattern gives each option its own specialized request to Claude, runs the requests in parallel, and aggregates the results in a final step. Its scalability comes from that separation: adding new options or criteria doesn't complicate the existing sub-tasks. Once Femi has one request per flooring type, cork becomes one more request with its own prompt, and its analysis joins the others in the final comparison. The hardwood, tile, vinyl and carpet prompts stay unchanged.